**How do I turn on a Skill in a Messages API request?**

*I uploaded a custom Skill to the Claude API. What does my `/v1/messages` call need so that Claude can use it?*

Two things. First, list the Agent Skill in `container.skills`, giving its `type` and its `skill_id`. Each Skill you want available gets its own entry with those two fields. Second, include the code execution tool in the same request. That tool is needed because Skills run in its container, so naming them in `container.skills` is only half of the setup. Once a Skill is available this way, Claude uses it automatically when it is relevant to the request. This works with all Claude models.